**Process Street workflow and workflow run tools**

The Process Street integration for Claude includes seven tools that deal with workflows and workflow runs:

```
listWorkflows
listWorkflowRuns
getWorkflowRun
createWorkflowRun
deleteWorkflowRun
assignWorkflowRun
listWorkflowRunAssignees
```

One of these, `listWorkflows`, names workflows themselves. The other six name workflow runs, with verbs for listing, getting, creating, deleting and assigning, plus a tool named for listing a run's assignees. All seven appear among the 24 tools on the integration's Claude marketplace listing.